`CMA_INFERENCE__CREDENTIALS__RENEW_BEFORE` maps to `inference.credentials.renew_before`, which defaults to `90s` on a self-hosted Claude Managed Agents server. It works with the `oauth_exchange` supplier, which provides short-lived tokens for a model gateway. The server drops a cached token this long before it expires and obtains another for the next model call. The value also acts as a minimum: any token valid for less time is refused. Set it lower than the lifetime of your tokens.

```yaml
inference:
  credentials:
    supplier: oauth_exchange
    renew_before: 30s
```